**Q: We manage our infrastructure in Terraform. Is there a way to read details about someone in our Anthropic organization from there?**

Yes. The Anthropic Terraform provider includes a data source named `anthropic_organization_user`, which reads information about a User in an Anthropic organization, such as the person's name, email and organization role. The provider manages an Anthropic organization and Claude Managed Agents resources as code. `terraform init` installs it from the Terraform Registry for any configuration that uses `source = "anthropics/anthropic"`, which is the only official source address. A provider runs with access to your Anthropic credentials, so one installed from any other address could read them. The provider is in public beta, and breaking changes may require updates to your configuration.